**Q: With compaction enabled on a Claude conversation in C#, should the compaction block be stored as its own message, apart from the rest of the reply?**

No, keep the reply in one piece. When you continue a conversation that uses the compaction beta (flag `compact-2026-01-12`, called through `client.Beta.Messages.Create`), append the entire `BetaMessage` content to the history as a single assistant turn. Each response block is wrapped from its JSON into a request block:

```csharp
using System.Linq;
using Anthropic.Models.Beta.Messages;

messages.Add(new BetaAssistantMessageParam { Content = resp.Content.Select(b => new BetaContentBlockParam(b.Json)).ToList() });
```

Here `resp` is the reply and `messages` is the history that the next request sends. Wrapping all the blocks this way in the Anthropic C# SDK carries the thinking blocks and the compaction blocks forward intact. The `System.Linq` import supplies `Select` and `ToList`.